# Troubleshooting: `curl` reaches the API but Claude Code can't connect

**Symptom.** Claude Code reports a connection error such as `Connection refused` or `Unable to connect to API`, yet this test succeeds in the same shell:

```bash
curl -I https://api.anthropic.com
```

In Windows PowerShell, run `curl.exe -I https://api.anthropic.com` so that the built-in `Invoke-WebRequest` alias isn't used. A passing test usually puts the cause between the Claude Code runtime and the network, so check the machine itself.

**A leftover `ANTHROPIC_BASE_URL`.** With this variable set, Claude Code sends model requests to its address instead of `api.anthropic.com`. If that address belongs to a local proxy or gateway that no longer runs, the result is `Connection refused`, while `curl` still gets through to the API. Print the value with `echo $ANTHROPIC_BASE_URL`, or `echo $env:ANTHROPIC_BASE_URL` in PowerShell, and also look in the `env` block of your settings files. Remove the stale value from your shell profile or settings, then start Claude Code from a new terminal.

**A bad nameserver on Linux or WSL.** Open `/etc/resolv.conf` and look for a nameserver that can't be reached. WSL is especially exposed, because it can inherit a broken resolver from the host.

**VPN remains on macOS.** A VPN client that was disconnected or uninstalled can leave a tunnel interface or a routing rule behind. Run `ifconfig` and look for stale `utun` interfaces, then remove the VPN's network extension in System Settings.

**A container runtime.** Docker Desktop and similar runtimes can intercept outbound traffic. Quit them and retry, which rules this cause in or out.